**Q: Weird bug. I send three separate `anthropic-beta` headers. All three betas work on the Claude API, but on Google-managed Claude in Google Cloud only one seems active. What's going on?**

The two platforms treat repeated headers differently. The Claude API reads every `anthropic-beta` header, whereas Claude Models on Google Cloud (Google managed) reads a single one and disregards the others. Any beta named in an ignored header has no effect. Merge the names into one comma-separated header:

```http
anthropic-beta: feature1,feature2,feature3
```

Substitute your real beta names for the placeholders. That format is valid on the Claude API too, so the same header code can serve both. Keep in mind as well that not every platform accepts every beta.